Because conversations begin in chat and agentic work happens remotely, a Claude Enterprise organization needs the capabilities that cover those two stages: Chat, and Cloud code execution and file creation. With both switched on, it meets the capability requirements for Chat and Cowork unified, the new unified Claude experience. The Cowork and Cowork in the cloud capabilities aren't on that list; the intent is for the unified experience to take their place over time.